Ines is writing a test for a Claude Code mod that records analytics events, and her test has to answer those calls itself. She needs the exact types to match and is unsure which file is authoritative.

Two files in Claude Code's `telemetry` mod matter here. `hooks/register.ts` is the hooks module, where the mod's behaviour lives. `types/index.d.ts` is the contract of the noun, meaning the `$.telemetry` interface with its `log` and `mark` calls.

That second file is the one declaration of `$.telemetry`, and three parties read it: the `telemetry` mod's own hooks, any mod that calls the noun, and a test that answers it. Ines should write her test against `types/index.d.ts`, and open `hooks/register.ts` when she wants to see the hooks themselves.